**`If other sessions work and this one keeps failing, start a new session`**

Claude Code shows this line after the original error when an LLM gateway has rejected both retries that follow an unrecognized `400` or `422` (the same body, then the body without earlier `thinking` or `redacted_thinking` blocks) and no further retry follows. Another retry of the same request, such as the retry without tool search, can come first. Later requests carry the thinking blocks again. A gateway that rewrites upstream error bodies should forward them unmodified so that Claude Code can recognize the error.